**Q: What is the docker-memory demo in Anthropic's claude-quickstarts repo supposed to show?**

It shows how to run managed-agent sessions on your own hardware while the agent keeps a memory store that persists from one session to the next. The demo is in `managed-agents/self-hosted-sandboxes/docker-memory`. Your host machine uses the `ant` CLI to poll a self-hosted environment, which acts as a queue of work. Each time the poller claims a session, it starts one Docker container for that session. The agent's tools are served from that container, on infrastructure you control, and the memory store carries what the agent remembered into later sessions.